# Design note: what stays closed when Claude Tag allows all hosts

Claude Tag sessions in Slack run in a sandbox, and a host has to be allowed before the sandbox can reach it. Even a link that appeared in web search results is no exception. Search hands Claude content to read and cite, whereas fetching the URL from the sandbox is a separate network request, so Claude may answer from a page and still be unable to open it.

Admins can relax host checks for traffic through Agent Proxy, which carries the sandbox's HTTP and HTTPS requests, by adding `*` as a domain entry. This note records the boundaries that remain.

## Credentials stay scoped

A connector gives Claude its own credential for a tool, and that credential is sent only to the connector's allowed websites. Adding `*` doesn't widen that list, and the entry itself never has a credential. The consequences are these:

- A request that the entry allows, bound for a host without a connector, is sent with no credential attached.
- A request to a host belonging to a federated connection can also pass with no credential.

## Internal addresses depend on hosting

| Destination, with `*` active | Anthropic-hosted environment | Self-hosted Agent Proxy |
| :- | :- | :- |
| Cloud metadata | Endpoints blocked | Known addresses refused |
| Private address ranges | Blocked, along with internal addresses | Proxy connects |

The self-hosted proxy also refuses session requests to link-local addresses. The second row deserves attention, because a self-hosted Agent Proxy does connect to private ranges. An admin should review which hosts sessions reach through that proxy before adding `*` for them.